Extended thinking on the Claude API, the deprecated mode that sets a fixed budget with `budget_tokens`, can be turned off for a request without any error. Two things cause it:

1. Code drops the thinking block from the assistant turn during a tool loop.
2. The request ends with a prefill, meaning assistant text supplied by the developer.

In both cases the turn in progress doesn't start with a thinking block, so the API serves the request with thinking off. Sending the assistant turn back whole, thinking block first, is the fix for a dropped block.